The baseline in the Claude Cookbook's scheduled repository reviewer (Claude Agent SDK, Python) is the earlier review against which a follow-up is checked. The notebook pins it to run 1. Repeating the follow-up there reports `prior_review_id_echoed=False` and prints `RESUME-LINK-BROKEN`, the lost-continuity marker, even though the session resumed properly. The companion script `scheduled_review.py` handles this differently, saving a new baseline after every run so that repeated follow-ups keep their link intact.